Two servers handle turns for a drone-fleet dispatch agent. Both offer Claude the same five functions, but conversations lose their cached prefix whenever a turn lands on the other server.

Cache diagnostics on the Claude API would report `tools_changed` here if the servers build the `tools` array differently. The type covers more than added or removed tools. Reordering the array counts as a difference, and so does `input_schema` JSON that is serialized non-deterministically, such as keys emitted in a different order. Prompt caching needs a byte-for-byte identical prefix, so equivalent definitions are not enough.

To confirm, include `diagnostics.previous_message_id` with the prior response's `id` on every turn and read `cache_miss_reason.type`. To fix it, send the same tool list each turn in one fixed order, and serialize schemas deterministically on both servers, for example by sorting keys.